**Q: We have a dashboard that's totally blank when someone first signs up, and I never know what to put there. Does Anthropic's Design plugin have a pattern for that?**

It does. A screen with no content yet is called an empty state, and the Design plugin's ux-copy skill structures its text in three parts: what this is, why it's empty, and how to start. The skill's example reads:

"No projects yet. Create your first project to start collaborating with your team."

That text identifies the area as the place for projects, explains that none exist yet, and points to the first action. For your dashboard, you would name what belongs there, say why nothing is showing, and give the starting step. The plugin is in the anthropics/knowledge-work-plugins repository on GitHub.